**Inline `-c` shell scripts and critical-path removal checks**

A command like `bash -c 'rm -rf ~'` passes a script to a shell with `-c`, and Claude Code reads such scripts looking for removals of critical paths. That reading can be turned off, though only in part: targets given as shell variables or positional parameters are checked regardless, and the remaining critical-path checks stay active. From Claude Code v2.1.288, the control is `CLAUDE_CODE_DISABLE_INLINE_SHELL_RM_PROMPT` with the value `1`. It only counts when it comes from the launching environment, never from the `env` block of a settings file.

```powershell
$env:CLAUDE_CODE_DISABLE_INLINE_SHELL_RM_PROMPT = "1"
claude
```